`respond`, under `client.beta.compliance.review.cases` in the Anthropic Python SDK, takes the Safety Case ID as its first positional argument and the finding as keyword arguments. It belongs to the beta Safety Cases API. On Claude Platform, `ANTHROPIC_ADMIN_KEY` holds a Console Admin API key.

```python
client = anthropic.Anthropic(api_key=os.environ["ANTHROPIC_ADMIN_KEY"])

case = client.beta.compliance.review.cases.respond(
    "rvc_01Hq3Zt8KpWv5NcR2yLbXs7D",
    determination="violation",
    policy_categories=["cyber"],
)
```

With a 200 result, `case` is the closed Safety Case, and `status.reason.type` set to `responded` confirms that Anthropic received the answer. That answer is permanent.